**I called the upload method once and got a `429`, yet my plugin has a new version. How?**

One call is not necessarily one request. The SDK and the `ant` CLI resend failed requests on their own by default, so a single call can send a Plugins API upload up to three times. Your code sees only the final response.

An earlier attempt may have stored the files even though the last response, taken alone, means nothing was stored. So when the last response is a `429`, or a `409` that carries no `error_code`, find out whether the upload was stored before sending it again. After Create a version, that means listing the plugin's versions and looking for one of yours that is newer than the `latest_version_id` you recorded before uploading.